Every time a player files a cheating report, a multiplayer game's moderation agent on the Claude API pulls the match log, the chat transcript, the account history and prior reports, one call after another. Each call makes its own trip out and back, adding another `tool_result` block to the conversation.

Programmatic tool calling is the Claude Platform approach for reducing those roundtrips. It collapses a sequence of tool calls into one code block. Claude writes the code, and Anthropic's code execution sandbox runs it, calling the functions from inside the sandbox.

The test of fit is whether the chain of calls can run as a single script. The moderation agent's four lookups follow the same pattern for each report, so they qualify. Their intermediate results stay out of the conversation history.